**Why `==1.2.3` doesn't pin a Python package**

The owner of a PyPI project can add files to a release after publishing it. For that reason the Claude plugin directory doesn't treat a version by itself, such as `uvx <package>==1.2.3`, as a pin. A plugin from a Verified organization pins its Python packages by starting the server with `uv run` and committing a lockfile that holds a PyPI wheel for every package. That lockfile is `uv.lock`.